The IT director at a regional carrier already uses several DXC Technology products and dreads another long integration project just to add AI to them. Anthropic's case study on DXC describes a product that bears on that worry: Assure, the orchestration platform that ties DXC's insurance portfolio together. Assure is API-driven and tied to DXC's existing solution portfolio, and for that reason, the case study says, clients connect without custom setups. Claude runs inside every layer of Assure, from reading claims documents to logging each action an agent takes for regulators. If the director asks how long the work has been under way, the answer is that DXC had been building on the Claude Platform for about a year to create Assure at the time of the case study.